**Where does the branching happen after the grader finishes? I'm sketching a state diagram for a Claude Managed Agents outcome and can't find the decision point.**

The decision point is the `result` field of the `span.outcome_evaluation_end` event. In Managed Agents (beta), an outcome is a task plus a rubric, and a separate grader scores each iteration of the work. Draw five arrows out of that event:

- `satisfied`: the outcome is over and the session goes `idle`.
- `needs_revision`: the agent iterates again.
- `max_iterations_reached`: grading stops, one final revision may follow, then `idle`.
- `failed`: the rubric fundamentally mismatches the task, and the session goes `idle`.
- `interrupted`: a `user.interrupt` arrived while the outcome was active.

An interrupt sent while the session is paused at its budget is accepted and ignored, so it produces no `interrupted` arrow.